Last spring, the Owner of a marketing agency's Team plan switched off Cowork and auto mode for everyone. Now he sees a copywriter using Claude Duet for Mac, with Claude clicking through an app, and wonders whether his switches failed.

They were never connected. Turning off Cowork or auto mode for an organization doesn't affect Claude Duet.

Other controls do govern it. The Mac app follows the organization's Claude Duet setting, which must be on for Team and Enterprise plans. Working in apps and reading folders follow the Computer use setting for Claude Desktop, which is off by default. An Owner or Primary Owner finds it in Organization settings > Capabilities > Claude Desktop > Computer use. If it's already on for Claude Desktop, it's on for Claude Duet too. Computer use is in beta, and each member still chooses whether to use it.